So that each later skill's artifact uses the same finished brand tokens and none has to work them out again, onboarding in Anthropic's Small Business plugin saves resolved values rather than the raw material scraped from the owner's site. They go into two fields of the `## Business context` block, Brand colors and Logo, whose format is given in `onboard-checklist.md`. The instruction to Claude comes from the website-research reference of the smb-onboard skill.